**Should a plugin's `.mcp.json` entry say `"oauth": true`?**

*Our remote MCP server needs users to log in, so I assumed I had to put `"oauth": true` in the plugin's `.mcp.json` entry for Claude Desktop on 3P. Correct?*

No, and that line will break it. Claude Code skips any server whose entry says `"oauth": true`. To add a remote MCP server to a plugin for Claude Desktop on 3P, write an entry in the plugin's `.mcp.json` using Claude Code's format and leave the `oauth` field out. The field isn't needed even when the server requires sign-in. Users handle sign-in themselves afterwards: they open **Plugins**, select the plugin, and find the server's row under **Connectors**.